A clinical pharmacologist sees that a pain trial lets participants keep taking their usual over-the-counter remedies. If scores improve, she asks, how will anyone tell which product deserves the credit?

The NIH-FDA protocol template for Phase 2 and 3 trials under an IND or IDE application puts this question to protocol authors directly. In the copy that comes with the clinical-trial-protocol skill in Anthropic's anthropics/healthcare repository, Section 6.5, "Concomitant Therapy," covers treatments permitted alongside the study intervention. Authors describe how allowed concomitant therapy might affect the outcome, for example through a drug-drug interaction or through direct effects on the study endpoints. They also describe how the independent effects of the concomitant and study interventions could be ascertained. The pharmacologist's comment on the draft asks the team to write both descriptions for the remedies it plans to allow.